Years of town council minutes need one-paragraph summaries, and the civic-records startup doing the work has no deadline tighter than "this month." Its developer wrote a drip-feed script that raises the sending pace a little at a time, because sudden jumps had been returning 429 errors from the Messages API.

Those errors came from ramp limits, which cap how fast an organization's token usage on a model can grow. The Claude Message Batches API fits this job because ramp limits don't apply to it.

Batches still have rate limits of their own, and all models share them. They include a requests per minute (RPM) limit to all API endpoints and a cap on how many batch requests can be in the processing queue at once. A batch request is one part of a Message Batch, so the developer sizes submissions against the queue cap.